**Why didn't it stick when Claude Code refreshed my `ant` sign-in?**

*My Ruby script (the `anthropic` gem) hit a 401 on an expired `ant auth login` token. I let the agent in Claude Code run `ant models list` to renew it, and then I had to log in all over again. What happened?*

Most likely the Bash sandbox was on. In Claude Code with that sandbox enabled, a run of `ant models list` started by the agent can't save the new token, and you may then have to sign in again.

Type the command yourself at the Claude Code prompt, with a leading `!`:

```
! ant models list
```

Run that way, the renewal works. If the command fails, sign in again with `! ant auth login`. Renewal is needed because the gem, through at least 2.22.0, never renews the sign-in itself.